**Q: It's all one physical computer, so why can't my Claude Code session in WSL 2 message the one I'm running natively in Windows? Same problem with a session in a container.**

Sharing a computer isn't enough in those two setups. In Claude Code cross-session messaging, which lets Claude send text between your sessions, a session inside WSL 2 and a native Windows session on the same computer can't reach each other. A session inside a container and a session on the host can't reach each other either.

What does work is two sessions inside the same container: they can message each other, including on a self-hosted runner. If your containerized session needs a partner to coordinate with, start the second session in that same container.